**Back in the day I sent Bedrock a bare model ID. Why do current Claude examples glue something onto the front?**

The longer string is an inference profile ID, which is how a request to Amazon Bedrock's `bedrock-runtime` endpoint names a Claude model. It has three pieces: a routing prefix, a period, and the base model ID. For Claude Opus 5.6, `global` and `anthropic.claude-opus-5-6` combine into `global.anthropic.claude-opus-5-6`. In most AWS regions the bare form fails with HTTP 400. For Claude Opus 5, the message reads:

```text
Invocation of model ID anthropic.claude-opus-5 with on-demand throughput isn’t supported. Retry your request with the ID or ARN of an inference profile that contains this model.
```

Adding a prefix that the model takes gives you the ID that the error asks for.